The platform team of an online game studio keeps its signing keys in its cloud's key service and doesn't want a loose PEM file for one more system. Its self-hosted Claude Managed Agents server signs agent tokens, and the signing key can live in a key management service.

Set `agent_identity.kms_key.provider` to `aws_kms` or `gcp_kms`. A provider requires `agent_identity.kms_key.key`, whose format depends on the service. For `aws_kms`, give the key's ARN. For `gcp_kms`, give the resource name of one key version.

```yaml
agent_identity:
  issuer: https://agents.example.com
  kms_key:
    provider: aws_kms
    key: <key ARN>
```

The environment variables are `CMA_AGENT_IDENTITY__KMS_KEY__PROVIDER` and `CMA_AGENT_IDENTITY__KMS_KEY__KEY`. Because the server takes exactly one place for the signing key, `kms_key` replaces `key_file` and `key_secret`. `agent_identity.issuer`, the `https://` URL in the tokens' `iss` claim, is still needed.